**The support screen that never shows up**

Marco, a freelance iOS developer, is building an app for a chain of bike shops. When he taps the help button, his logs show that the Zoom support service has started, yet nothing new appears on the phone.

The partner-built Zoom plugin for Claude (in anthropics/knowledge-work-plugins) covers this case on the iOS Common Issues page of its contact-center skill, under "Service Starts But View Never Appears." According to that page, there are two possible causes: the app is missing `fetchUI` handling, or it uses the wrong navigation presentation path.

The page's fix is to ensure that the returned view controller, the iOS object that manages the screen, is pushed or presented on the main thread. Marco therefore confirms that his code handles `fetchUI`, checks the navigation path that shows the returned view controller, and makes sure the push or presentation happens on the main thread.